Lucia, a recruiter, linked a few of her own tools to her claude.ai account. In a shared hiring channel in Slack, she wants Claude to use one of them for her question, though the admin never set up that tool for the channel. She also wonders whether doing so adds it to the channel's setup.

With Claude Tag, available on Team and Enterprise plans, two sets of connectors exist. Claude Tag connectors are the ones an Owner or a Claude Tag admin configures for all of Slack, one workspace, or one channel. A member's personal claude.ai connectors are separate from that configuration. Claude can use Lucia's personal connectors in a channel for her own requests, after she allows it. She mentions `@Claude` with her request, and her connectors remain apart from what the admin configured.